**We're about to share a channel with a second workspace. I've always treated that as a Slack-only change. Does it touch Claude's access at all?**

It does. Sharing a Slack channel with another workspace changes which Claude Tag Bundles apply in it. Bundles are named sets of access such as connectors and repositories, so a change in the Bundles that apply affects what Claude can reach in that channel.

An audit through the Claude Tag API (beta, Claude Enterprise organizations only) normally matches each Bundle target's `slch_` ID to a channel, or its `slws_` ID to a workspace and that workspace's channels. Treat shared channels as exceptions to that matching, and review their Bundle access again after the channel is shared.